Every customer of a business software firm gets the same campaign, and the marketing director has watched the response flatten. She wants to know how another company reasoned through that moment. At Cox Communications, per the Claude case study of June 29, 2026, leadership set three priorities for adopting AI: revenue growth, customer experience, and cost. Growth ranked first and was the hardest to deliver. Sarah Kim, Head of Marketing for Cox Business, said, "The one-to-many marketing approach was no longer delivering the growth we needed." Meeting revenue ambitions, she explained, meant shifting to a more targeted, personalized approach and orchestrating engagement from awareness through close. In her words, "AI became essential to operationalize and scale this new go-to-market model across marketing and sales."